During a code review at an apartment-listings startup, someone notices that the container definition for the team's photo-tagging worker exports the server's main credential alongside ordinary settings. The worker is their own and serves self-hosted Claude Managed Agents.

When your own worker holds the server API key in an environment variable, agents can read it. An upgrade doesn't cancel the key, and the fix can be done before upgrading, in this order:

1. Take the key out of the worker.
2. Replace it using the procedure for the sample server API key: stop clients and your own workers, wait for sandboxes to save their memory store files, generate a key with `openssl rand -hex 32`, set it as `CMA_SERVER__API_KEY`, save the logs, and restart the servers.
3. Replace the environment keys too.